**Adding OpenTelemetry with Claude Code's help**

A developer who asks for OpenTelemetry to be added can be offered two kinds of tracing, SDK tracing and API tracing. The guidance behind that offer also records which credentials became able to manage OpenTelemetry destinations: Workload Identity Federation tokens and service account keys. Both pieces arrived on October 22, 2026, when Claude Code version 2.1.309 updated its `/claude-api` skill.